`compact-2026-01-12` is the beta name that compaction requires on the Claude API. With the Anthropic Go SDK it is listed in `Betas` on `anthropic.BetaMessageNewParams`. The same request also adds an entry to `ContextManagement.Edits` whose `OfCompact20260112` member points to an empty `anthropic.BetaCompact20260112EditParam`. The params are then passed to `client.Beta.Messages.New`.

```go
Betas: []anthropic.AnthropicBeta{"compact-2026-01-12"},
ContextManagement: anthropic.BetaContextManagementConfigParam{
    Edits: []anthropic.BetaContextManagementConfigEditUnionParam{
        {OfCompact20260112: &anthropic.BetaCompact20260112EditParam{}},
    },
},
```